# Decision guide: stepping away from a Claude Desktop Code session

A session in the Code tab of Claude Desktop can run on your machine, over SSH, or in the cloud. The right move before you leave your desk depends on where the work stands.

**The long task hasn't started, and the computer will be off.** Select an environment under **Cloud** in the environment selector as you start the session. Cloud sessions use Anthropic-managed infrastructure by default, so quitting the app or powering down doesn't end them. This fits large refactors, test suites, and migrations.

**The conversation is already under way.** Open the **⋯** menu, found after the session title or on the session's sidebar row, and select **Continue in cloud**. A cloud session starts with your conversation carried over as a summary. Read the dialog before confirming, because it says whether your files move as well and whether the original session gets archived once the cloud one is ready.

**The session runs over SSH or in WSL.** **Continue in cloud** can't move either kind. An SSH task is able to keep going while Desktop is disconnected, with one caveat: with a Claude account, it can stop when its sign-in expires.

**You want the same local or SSH session visible on another device.** Connect it with Remote Control. A connected session is listed at claude.ai/code and in the Claude apps on devices signed in to your claude.ai account.